**Decision guide: JSON outputs, strict tool use, or both?**

Structured outputs on the Claude API consist of two features, and the right one depends on which part of an application is breaking.

**Is the problem in Claude's answer?** Choose JSON outputs, which you request through `output_config.format`. They set the format of the response so that it follows your schema. Typical jobs include:

- pulling data out of text or images
- classifying content into categories
- producing structured reports
- formatting API responses

They are also the fix when careful prompting still leaves you with invalid JSON, absent fields, types that change between responses, or other schema violations.

**Is the problem in the inputs Claude sends to your tools?** Choose strict tool use by setting `strict: true` on the tool. It guarantees schema validation on tool names and inputs. JSON outputs will not help here, because the response schema does not reach tool calls. It covers Claude's direct output and leaves tool calls, tool results and thinking alone.

**Do both parts need to follow a schema?** The two features work independently, and they can also share one request. A combined request has two possible shapes of reply: Claude might call the tool first, which produces a `tool_use` block, or it might answer with the JSON, which arrives in a `text` block. Write your handler to inspect the type of each content block before processing it.

As an example, a support application that sorts tickets into categories needs only JSON outputs. If the same application also gives Claude an order lookup tool that fails on malformed inputs, it adds `strict: true` to that tool and branches on block type.